Sofia, a data engineer, is charting whether oversized uploads skip her organization's file check. Her chart treats a blank value as "no", and she doubts that is right.

The value is `allow_files_over_limit`, an optional boolean on the Compliance API's `inference_hooks_config_updated` activity (`GET /v1/compliance/activities`), which records changes to Inference hooks configuration. It says whether a file over the size limit is accepted with no file validation, as configured after the change.

Null or absent is not the same as false, and it arises in two cases. One is a save that left the setting out when the setting is not available to the organization. The other is the record written when the organization's Inference hooks setting was turned on, which sets `enabled` to false; there the field is null or absent unless file validation was on. Sofia should chart blanks as a third state.